To let a new law clinic student practice interviewing without a real client at stake, Anthropic's legal-clinic plugin has Claude answer as an invented client while the student runs the actual `/client-intake` command. The scenario fits the practice area; the housing example features a fake tenant, Maria, and asks whether the summary spotted the habitability defense. A debrief follows on what was caught, where the student should have dug further, and what to flag for the professor. This is the first practice exercise of the ramp skill in the anthropics/claude-for-legal repository.